The Flourish MCP Server, the server behind the Flourish Financial listing in the Claude marketplace, is built for financial advisors. According to that listing, it lets advisors securely explore client data and unlock insights directly within Claude. The listing names three kinds of work in particular: accessing client details, managing invitations and reviewing account information.